**Q: Missing a bad clause would hurt us. What wording gets a Managed Agents workflow run to catch what the first pass overlooks?**

Add a second-look line to the agent's `system` prompt. In Claude Managed Agents (beta), the agent writes its dynamic workflow from that prompt, so this shapes the run:

```text
In a run, use one agent per contract. Then have a second agent review every contract, not only the flagged ones, and look for what the first one missed. Anything that fails review is redone and reviewed again.
```

It fits jobs where a miss is costly: reviews, audits, research, or any request that stresses accuracy or completeness. The price is about one more agent per item, each using tokens. Leave the line out when the job is supposed to be cheap or fast.